`@skills-dir` ends the id of a Claude Code plugin that you saved as a directory under `~/.claude/skills/` or under the project's `.claude/skills/`. The directory has to contain a `.claude-plugin/plugin.json` manifest. The manifest's `defaultEnabled` value decides whether the plugin is on, unless a settings file overrides it by setting `"<name>@skills-dir"` to `true` or `false`:

```json
{
  "enabledPlugins": {
    "notes-helper@skills-dir": true
  }
}
```